**Do review summaries in an EFS bucket last as long as the other review files? I assumed everything review-related shared one clock.**

Summaries have their own rule. In an Enterprise Frontier Safeguards (EFS) S3 bucket, a summary expires after `TranscriptsExpiryDays` or `ReviewExpiryDays`, whichever is shorter. With the defaults of 28 and 2555, that is 28 days, the same as a transcript.

`TranscriptsExpiryDays` accepts a whole number from 1 to 28, and you keep the default unless Anthropic gives you another number. An expired transcript or summary becomes a noncurrent version, which expires 3 days later. The timing is not exact: S3 rounds each step up to the next midnight UTC and removes expired objects in the background, so removal can lag.